The Anthropic Trust Center, at https://trust.anthropic.com, makes security documentation available for both Claude Desktop and Claude Desktop on 3P, the third-party mode that routes model inference through a provider the organization configures. Three kinds of material are offered for these products: security architecture documentation, threat-model documentation, and data-flow documentation. Anthropic's certifications and compliance reports are found at the Trust Center too.